**Q: We inherited a couple of services with no API spec at all. One of them is event-driven. Can the Swagger Contract Testing plugin produce specs from the code?**

It can. The Swagger Contract Testing plugin in the Claude marketplace has two spec-generation skills, both intended for cases where no spec exists and both using a tool called ripwire. The oas-generator skill generates an OpenAPI 3.x YAML spec from a provider codebase, for a service that doesn't have an OpenAPI spec published. The asyncapi-generator skill generates an AsyncAPI 3.x YAML spec from a service codebase and is meant for event-driven services. For your event-driven service, asyncapi-generator is the matching skill, and oas-generator covers any service that needs an OpenAPI spec.